Extended thinking (type `"enabled"` with `budget_tokens`) lists five supported model IDs: `claude-mythos-preview`, `claude-haiku-4-5-20251001`, `claude-opus-4-6`, `claude-sonnet-4-6`, and `claude-opus-4-5-20251101`. Seven platform entries carry the status stable: the Claude API, Amazon Bedrock, Amazon Bedrock (`bedrock-runtime`), Claude Platform on AWS, Claude Models on Google Cloud (Anthropic managed), Claude Models on Google Cloud (Google managed), and Microsoft Foundry. The stable status coexists with the fact that extended thinking is deprecated.